Thirty-two findings is the most a Claude Code review reports when it delivers results through the `ReportFindings` tool, which Claude uses when a host application like the desktop app requests the findings list. That cap holds even after you change the usual limit of `/code-review`. To change that limit in Claude Code v2.1.288 or later, pass `--max-findings <n>` for up to `n` findings, or remove it with the value `all`:

```text
/code-review --max-findings all
```